A release bot for a mobile-app team runs long test loops on Claude Sonnet 5.6. Engineers switch branches between runs and type comments while tools are still working, and the developer has been patching both into the opening prompt.

Claude Sonnet 5.6 has preserved thinking, so altering earlier content can invalidate the thinking after it and draw a 400 error from the prefix check. Both kinds of text belong in the outgoing user message. Words typed during a tool loop are added to it. A changed value, such as the branch or the date, gets a text block of its own, positioned after any tool results:

```json
{
  "role": "user",
  "content": [
    { "type": "text", "text": "Environment update: the current branch is now release-2." },
    { "type": "text", "text": "Run the tests again." }
  ]
}
```

The bot mentions the branch only when it changes and leaves that block in the history.